`CLAUDE_CODE_RESUME_INTERRUPTED_TURN=1` makes Claude Code continue an interrupted turn when a session is resumed. It applies, for example, after SIGTERM stops a non-interactive `claude -p` run and leaves the in-progress turn unfinished with no result recorded. Without the setting, Claude Code leaves the interrupted turn as it is on resume, and your next prompt drives the conversation.